The flags `-no-CApath -no-CAstore -CAfile` are common to the Helm and Docker Compose versions of one MCP tunnel check in Claude Enterprise. The check, run with OpenSSL 3, confirms that the stored certificate authority (CA) signed the stored server certificate:

```bash
openssl verify -no-CApath -no-CAstore -CAfile <ca.crt>
```

Helm passes an exported `ca.crt` and pipes the server certificate in, while Docker Compose passes `data/ca.crt` and names `data/tls.crt`. Switching to a CA that setup added continues only on `OK`; with any other output, revoke nothing.